MCP resources are the Model Context Protocol primitive to use when you need to get data into your app. Common examples include populating autocomplete options in the UI, adding context to messages before they are sent to Claude, and displaying lists of available documents or files. In each case the application code controls when the resource data is fetched and how it is used.